**Q: I found a really telling failure in my Claude app's eval. Should I restructure the system prompt around it and paste the case in as an example?**

Neither step is advisable. Rewriting the whole prompt around a pattern seen in one failure is the most common way to make the score go down.

A proposed change should meet three conditions. It cites the traces (run records) that motivate it. It describes the failing behavior instead of pasting the failures' content into the prompt. And it is scaled to how many cases show that behavior, not to how vivid one failure feels.

So read the other train cases, the ones set aside for iteration, and count how many share the pattern. Let that count decide how large the edit should be.